**Q: Creates and updates both seem to be POST requests on Claude Platform on AWS. How do I tell which IAM action applies for environments, vaults and memory stores?**

Check whether the path names one item. A POST to the collection route creates, a GET on it lists, and a POST to `/{id}` updates:

| Collection route | `POST` | `GET` | `POST` to `/{id}` |
| --- | --- | --- | --- |
| `/v1/environments` | `CreateEnvironment` | `ListEnvironments` | `UpdateEnvironment` |
| `/v1/vaults` | `CreateVault` | `ListVaults` | `UpdateVault` |
| `/v1/memory_stores` | `CreateMemoryStore` | `ListMemoryStores` | `UpdateMemoryStore` |

For example, `POST /v1/vaults` needs `CreateVault`, whereas `POST /v1/vaults/{id}` needs `UpdateVault`. In an AWS IAM policy, write each action with the service prefix, as in `aws-external-anthropic:ListEnvironments`.